A nonstandard port on a public host is open to sandboxes in self-hosted Claude Managed Agents only if the egress gateway's allowlist names it. Without a port, a hostname covers 443 for `https` and 80 for `http`. With one, it covers that port and nothing else. The allowlist is `egress.allowed_hostnames`, which matches exact hostnames, has no default, and requires `egress.gateway_enabled: true`. This excerpt omits the gateway's other required settings:

```yaml
egress:
  gateway_enabled: true
  allowed_hostnames:
    - api.example.com        # 443 for https, 80 for http
    - api.example.com:8443   # 8443 only
```